**`onRecording2MP4Done()` and the recording path**

`onRecording2MP4Done()` is the Zoom Meeting SDK callback that signals completed MP4 conversion and supplies the exact path of a local recording on Windows. The partner-built Zoom plugin's local-recording guide, in Anthropic's knowledge-work-plugins repository, says these recordings go to the user's Zoom recordings folder. That folder defaults to `%USERPROFILE%\Documents\Zoom\`, and the meeting's subfolder takes the form `Meeting ID - Date/`.

```cpp
virtual void onRecording2MP4Done(
    bool bsuccess,
    int iResult,
    const zchar_t* szPath
) override;
```